**A Slack thread I started with Claude weeks ago now fails every single time, yet fresh threads work fine. Don't all threads use our org's latest settings?**

No. A Claude Tag thread keeps the skills, plugins, and custom instructions it started with. A thread created weeks ago can therefore fall out of step with your organization's current setup, while new threads keep working.

Retrying in the old thread will usually keep failing the same way, so more mentions are unlikely to help. Send `@Claude !restart` in the thread to get a fresh session with the organization's current configuration, or start a new thread, restate your request, and paste a link to the old one for context.